A junior developer at a travel startup printed a colleague's spending cap on an internal page and it read $50,000, which alarmed everyone. On another row she labeled an empty value as "unlimited." Both mistakes come from misreading `amount` in the Claude API's `SpendSummary` object, the report row found in `spend_summary` of the Deny Spend Limit Increase Request response. `amount` is the effective limit as a non-negative integer decimal string in the minor unit of `currency`, which means cents for USD. So `"amount": "50000"` with `"currency": "USD"` is $500. A `null` amount says only that no limit applies for that row's `period`. Each period resolves independently, so a member with no daily cap may still be held by a weekly or monthly one.